**Q: We sometimes roll Claude Desktop back a version when an update causes trouble. Is that safe for people who use SSH sessions on Bedrock?**

Check first whether they have used `/resume`. Once a user has resumed a Claude Code session saved on an SSH host this way, don't move that device back to an earlier Claude Desktop release. The feature, which requires Claude Desktop 6.28899.6 or later on Amazon Bedrock and a Linux or macOS host, comes with checks such as which provider the host uses and who owns or can write the session file. An earlier release starts a resumed session without these checks.